**Walking through every page of federation rules**

To read past the first batch of federation rules on the Claude API, take the cursor that came back in the last response and send it with the following request. Stop when the cursor is null, which signals that no results are left. On the beta List Federation Rules endpoint (`GET /v1/organizations/federation_rules`), the cursor arrives in the `next_page` response field and goes back out in the optional `page` query parameter. It is opaque, so it is not a page number you can compute.